**Is the manual tool loop the "serious" way to stream?**

*I've written agent loops by hand for years and figure production Python code on the Claude API should do the same. Any reason not to?*

The Python tool runner (`client.beta.messages.tool_runner`, in beta) already streams with `stream=True`. A hand-written loop around `client.messages.stream()` is intended only for applications that don't use the runner and need per-token streaming with tools.

If that describes yours, add `"eager_input_streaming": True` to every user-defined tool definition, next to `name`, `description` and `input_schema`, so inputs stream as they are generated. That flag shifts work to you. The server stops validating the input, so your loop must validate the parsed arguments before it runs the tool. Malformed JSON can parse into a silently truncated object without raising anything.